**Finding out where a Claude directory submission stands**

A developer who has sent a plugin bundle or an MCP connector to the Claude directory can't count on a set number of days, because review has no fixed duration. What they can check is whose move it is. Each submission carries a single status that shows it as being handled by Anthropic, waiting on the developer, or already live. These statuses appear in the developer portal, at claude.ai/directory/manage.